**A subagent is busy on a task we no longer want. Will archiving its thread stop it? We're on Claude Managed Agents with Python.**

Not by itself, since archiving succeeds only on an `idle` thread. Stop the running thread first with a `user.interrupt` event that names it, then archive:

```python
client.beta.sessions.events.send(
    session.id,
    events=[{"type": "user.interrupt", "session_thread_id": thread.id}],
)
archived = client.beta.sessions.threads.archive(thread.id, session_id=session.id)
print(archived.status, archived.archived_at)
```

Be sure to include `session_thread_id`. Without it, the interrupt hits every non-archived thread in the session, including the primary. The interrupted child won't send the primary thread's agent its end-of-turn report. This sequence doesn't apply to workflow run threads in the beta: an interrupt naming one stops nothing, and you can't archive it while the run is open.